To tidy up naming, a karaoke-app engineer proposes destroying the whole Terraform-managed Claude setup and rebuilding it from scratch. A colleague asks what happens to the keys that production servers hold.

With the Anthropic Terraform provider, `terraform destroy` does the following when deletion protection (on by default for some resources, and an error while on) isn't blocking it:

| Resource | Result |
| --- | --- |
| `anthropic_workspace` | Permanently archived, along with its Developer API keys |
| `anthropic_service_account` | Permanently archived, along with its service account keys |
| `anthropic_federation_issuer` | Permanently archived |
| `anthropic_federation_rule` | Permanently archived |
| `anthropic_telemetry_destination` | Deleted |

The production servers' Developer API keys would be archived for good together with their workspace, and any service account keys would go with their account. The colleague's question settles it: a rebuild would mean replacing those keys, so the engineer drops the proposal.